Someone who wants to create a website on Netlify, deploy it, manage it or secure it with Claude's help can look in the Claude marketplace, where a plugin for exactly these four jobs is listed. That plugin is called Netlify, and its page sits at claude.com/marketplace/plugins/netlify. An option labelled "Add to Claude" appears on that page and opens in a new browser tab.